Working alone on a tutoring website, freelance developer Karim has a cautious plan. He will install the newest major release of Anthropic's PHP library but hold off on the new version of the API, hoping that none of his code will then need to change.

The plan does not avoid the risk. Anthropic's changelog says that the new major versions of the client SDKs and the ant CLI, released with API version 2026-10-21, carry breaking changes of their own. A breaking change is one that can stop existing code from working until it is updated. These changes belong to the releases themselves, so they apply whichever API version is sent.

For Karim, moving to PHP SDK 1.0.0 means accounting for that library's breaking changes even if his requests send a different API version. Anthropic's migration guide walks through the upgrade.